**I found the wrong tunnel ID in `.env` on our Docker Compose host. Can I fix it and redeploy right away? This is a Claude Enterprise MCP tunnel.**

Make the edit, but don't deploy it yet. On Docker Compose, the values to change are `TUNNEL_ID` and, if it's also wrong, `TUNNEL_DOMAIN`, in the first host's `.env`. A Helm install keeps the same settings in its values as `tunnel.id` and `tunnel.domain`. Take the replacements from the correct tunnel's page, which an Owner opens from **Organization settings > Tunnels** in claude.ai.

After a wrong ID, you may need credentials for the correct tunnel first, and deploying the correct value is the stage that follows. On Argo CD, turn off automated sync before editing, because it would deploy the change immediately.